# The Documentation Burden at Banner Health

Banner Health is one of the largest nonprofit health systems in the United States. It operates 33 acute-care hospitals, 400 clinics and a health plan with 1.2 million members, and its more than 55,000 employees serve more than 3.5 million people across Arizona, California, Colorado, Nebraska, Nevada and Wyoming. Anthropic's customer case study of Banner describes the problem that led the organization to build BannerWise, its enterprise AI platform.

According to that case study, a heavy and growing administrative burden was burning out Banner's care providers, as at many health systems nationwide. Physicians finished a full day of patient care and then spent two to three more hours each night on chart preparation and intake processes.

Oncologists felt the load acutely. To create a history of present illness for a complex referral, they had to review hundreds of pages of patient notes: lab results, imaging reports, treatment histories and consultation notes. Dr. Gary Walker, Chief of the Division of Radiation Oncology at Banner MD Anderson Cancer Center, described the upper end: "On extreme examples, you get a referral from perhaps another clinic where they could have 100, 200, 300 pages of documents that we have to go through." Among hematology oncology physicians, 20% of documentation time fell between 6 PM and 6 AM.

A national provider shortage formed the backdrop to this strain. Banner responded with a dated target: a 50% reduction in administrative tasks for clinicians by the end of 2029, reached while improving patient and provider experience. The challenge was to increase care access and capacity while letting medical professionals focus on caring for patients instead of doing data entry.